A game studio moves the services that connect Claude to its build-status tools onto a new cluster. The firewall rules were copied over, yet a log line now reads:

```
HTTP 403 Forbidden
```

The studio restricts access to Claude with a Claude IP allowlist, and in Claude Enterprise that allowlist also applies to the connect tokens and setup tokens of MCP tunnels. The new cluster leaves the network from an egress address (its outgoing IP address) that nobody added.

A missing address shows up in two ways: setup fails with 403, or the tunnel client logs `HTTP 403 Forbidden`. The fix is made by an Owner or Primary Owner of the organization, who adds the egress address of each cluster, host or forward proxy that the tunnel stack uses. The developer sends the new cluster's address to that person.